When a deployment last ran and when it runs next can be read from the output of `GET /v1/deployments` in the Claude API's Managed Agents beta. The example response gives the previous run as `last_run_at` and future runs as the array `upcoming_runs_at`. Beside them are the cron `expression` (such as `0 9 * * 1-5`), the `timezone` (such as `America/Los_Angeles`) and `type: "cron"`. All five belong to the deployment's `schedule` object.

```json
{
  "type": "cron",
  "expression": "0 9 * * 1-5",
  "timezone": "America/Los_Angeles",
  "last_run_at": "2026-03-16T16:00:09Z",
  "upcoming_runs_at": ["2026-03-17T16:00:00Z", "2026-03-18T16:00:00Z"]
}
```